**One Cargo feature and one client per cloud platform (Rust)**

Moving a Rust project to a cloud platform for Claude involves two pieces: a Cargo feature for that platform, and a client specific to it. The Claude API Rust SDK keeps those clients in `anthropic::platforms`. Setup details for each platform appear in the crate source at `src/platforms/<module>/mod.rs`, and the supported platforms are listed at `https://platform.claude.com/docs/en/cli-sdks-libraries/sdks/rust.md`.

```rust
// after: cargo add anthropic --features bedrock
let client = anthropic::platforms::bedrock_mantle::ClientBuilder::from_env()
    .region("us-east-1")
    .build()?;
```